# Questions about link sharing in Claude Docs on Free, Pro, Max, and Ultra plans

**Can I share a Claude Docs doc on the Free plan?**
Yes, by link. Free, Pro, Max, and Ultra plans can all share a doc with anyone who has the link. Free plans can't send invitations, while Pro, Max, and Ultra plans can also invite people by email.

**Can someone edit my doc through the link?**
No. The "Anyone with the link" setting gives view access only. Claude Docs has three access levels for shared docs: Viewers read, Commenters read and comment, and Editors read, edit, and comment. To let a specific person comment or edit from a Pro, Max, or Ultra plan, invite them by email.

**Does a link reader need a Claude account?**
That depends on when the doc was created. For most docs created after 4 PM PT on December 14, 2026, the link opens with no account and no sign-in. Docs older than that require the reader to sign in.

**Why does my friend say the chart is missing?**
Your friend may not be signed in. Comments, charts, diagrams, and some other parts of a doc aren't shown to people who aren't signed in.

**I made my co-author an Editor. Why can't they change the doc's name?**
Renaming belongs to the owner alone, meaning the person who created the doc. The same is true of deleting it. No access level, Editor included, grants either action.